**How do I review the commands an Agent Skill tells Claude to run?**

*The Skill I'm looking at has Claude run a few bash commands and read some files. Each one looks harmless on its own. Is checking them one by one enough?*

Not quite. Begin with an inventory: write down every bash command, file operation and tool reference in the Agent Skill. Instructions that direct Claude to use bash, file operations or other tools are a Medium-concern indicator in enterprise review, and the task is to see which operations get performed.

Then look at the list as a whole. A Skill that uses file-read tools and network tools together poses a combined risk that you should consider explicitly, even when each operation seems ordinary in isolation.